Create Workspace Member, a beta organization endpoint of the Claude API, can be called from the shell with curl. The API key travels as a Bearer token in the `Authorization` header, the Workspace ID fills the URL, and the JSON body names the user and the role to assign:

```bash
curl https://api.anthropic.com/v1/organizations/workspaces/$WORKSPACE_ID/members \
    -H 'Content-Type: application/json' \
    -H 'anthropic-version: 2026-10-21' \
    -H "Authorization: Bearer $ANTHROPIC_API_KEY" \
    -d '{
          "user_id": "user_01WxYzAbCdEfGhJkMnPqRsTu",
          "workspace_role": "workspace_admin"
        }'
```